**Q: I keep clicking through the same confirmation boxes in Claude Code all day. Can a script answer them for me?**

It can, through the PermissionRequest hook. Hooks are commands that Claude Code runs automatically on specific events, and this one fires just before Claude would show a permission dialog. Your script then decides whether to allow the action, deny it or still ask you. Anthropic's December 11, 2025 hooks article suggests using PermissionRequest to auto-approve test commands that you run dozens of times per session and to allow read operations on specific directories without prompts. On the restrictive side, it suggests blocking write access to production configuration files and denying any command that matches a dangerous pattern.